Pull requests at Hannah's company come from many hands, and she leads the three people who review them. Diffs that look fine in isolation sometimes break logic or open a hole elsewhere in the codebase, and her reviewers lack time to trace every connection.

Claude Code's Code Review fits this stage. It runs on pull requests as a multi-agent review of both correctness and security, with full codebase context. Code Review is available on Team and Enterprise plans, so Hannah should confirm her organization's plan first.

In a typical security stack, it sits after the in-session and on-demand checks and alongside CI scanning. The security-guidance plugin, its in-session companion, has Claude fix common vulnerabilities while writing code, which reduces what reaches the pull request. Code Review catches what does reach it.